Dynamic Client Registration (DCR) causes Claude to register a new OAuth client on every fresh connection to a remote MCP server. On a busy connector, that can leave very large numbers of registered clients on the authorization server. Servers expecting high traffic from the Claude connector directory should therefore prefer a Client ID Metadata Document (CIMD) or `oauth_anthropic_creds`, the type for Anthropic-held client credentials. Both of those avoid the registration call entirely.